Beatriz passed a bakery chain's payroll glitch to the engineers on Monday and moved on. On Wednesday the owner called, upset at hearing nothing. Beatriz had assumed the ticket was no longer hers.

"Don't escalate and forget," says the customer-escalation skill in Anthropic's customer-support plugin. Support keeps ownership of the customer relationship after the handoff. That means checking with the receiving team for progress and updating the customer even when there is no new information, for example: "We're still investigating — here's what we know so far". It also means adjusting the severity if the situation gets better or worse, and documenting all updates in the ticket for an audit trail.

When the engineers fix the glitch, Beatriz still has to close the loop. She confirms the resolution with the owner, updates internal tracking, and captures what the team learned.